**I assumed project breakdowns only exist for dollars. Is there a way to see tokens by project or cost code?**

Token usage breaks down the same way. The Usage and Cost Analytics API has a usage endpoint alongside its cost endpoint, and you send it the same parameters: the dates and group-by values such as `claude_project_id` and `tags.claude_project[cost_code]`, where `cost_code` is the key of a project tag set on your claude.ai projects.

What changes is the row. Where a cost row holds `cost`, a usage row holds `usage`, so update the code that reads it. In the C# and Go SDKs, read `Usage` in place of `Cost`. The request can cover up to 31 days. Grouping by project and project tag is a beta feature for Claude Enterprise organizations with access to project tags.